**What kept state alive in servers where sessions seemed to work**

Some Model Context Protocol (MCP) servers appeared to hold session-scoped state without trouble. In most such cases the state persisted because the server's process kept running, and those servers were usually stdio servers. The persistence came from the transport, not from anything the protocol's session concept provided. That observation belongs to SEP-2567, dated 2026-03-11, which made it while arguing that session-scoped application state often did not survive.